A user pastes a link, your own lookup tool returns a link, or a previous web search or web fetch result lists a link. In each of these three cases, Claude Platform lets Claude retrieve that page with the web fetch tool under the default settings. What the cases share is that the address appeared in the conversation context before the fetch was attempted. This prior-appearance requirement exists for security reasons and is called URL validation.